**`mcp_servers` entries hold the connection details (beta mid-conversation MCP)**

Each entry in `mcp_servers`, a Claude Messages API request parameter, describes how to reach one MCP connector server. It stays the home of the URL and token even when the server is added partway through a conversation, a beta feature. The `tool_addition` block that offers the server's tools never contains either value; it identifies the server through `mcp_server_name` and nothing more. Requests that use the MCP connector keep the connector's data retention terms.

```json
{
  "type": "url",
  "url": "https://mcp.example.com/calendar",
  "name": "calendar",
  "authorization_token": "YOUR_TOKEN"
}
```